The built-in refusal-fallback middleware of the Anthropic SDK gives a declined request a second chance on another model. Middleware is code that runs around the SDK's HTTP requests. This one watches calls made through `client.beta.messages` (the Python spelling), and when Claude declines one with `stop_reason: "refusal"`, it automatically sends the same request to a fallback model. It does nothing until you register it. On a streaming request, it can hand the refusal back to your code with no second send, even when a fallback model remains.